An inventory-reconciliation agent lets code written by Claude query the company's stock lookup tool. The developer sees a code call with no result, answers the lookup, and then gets another lookup request while the code's output is still missing.

This is programmatic tool calling on the Claude API. The client `tool_use` block comes from code running in the `code_execution` tool, and its `caller` field names the `code_execution` block that made the call. The response looks like one with a deferred server tool, but this code has already started and is paused waiting for results.

To resume it, send a user message containing only the `tool_result` blocks, and pass back the `id` from the response's `container` field. The `code_execution` block's own result arrives once the code completes, which can take more than one round of tool results, so the agent keeps answering lookups until then.